**I host a couple of MCP servers on Alpic.ai and keep switching tabs whenever a deploy goes wrong. Is there anything in the Claude marketplace that works with Alpic?**

Yes. The Claude marketplace has a listing named Alpic, described as "Manage your MCP Servers and MCP Apps hosted on Alpic". It names three jobs: managing your projects, debugging deployments and checking analytics. Debugging deployments is the one that matches your situation.

The scope is tied to where things are hosted. The Alpic listing covers any MCP server and any MCP App that you host with Alpic.ai, so both of your servers qualify as long as they run there. The listing page has an "Add to Claude" link.